**Three resource files, then a separate step for the secret**

Secrets are the one thing `ant apply` never handles, which is why the Sentry credential in the Sentry triage quickstart is created afterward by `oauth_setup.py`. What `ant apply` does take is the vault file `vaults/sentry-triage.yaml`, the environment file `environments/sentry-triage.yaml`, and the agent file `agents/sentry-triage.md`, where configuration sits in the frontmatter and the system prompt in the prose. Ahead of both steps, the org and project slugs, which are not secret, are saved to the ignored `sentry-config.json`. The script in anthropics/claude-quickstarts that runs this sequence is `setup.sh`.